How far a credential from Claude's `ant` CLI reaches depends on the kind of sign-in that produced it. If your work stays within a single workspace, the ordinary `ant auth login` covers it, and that workspace is also its limit. Tasks that alter things across the entire organization need two things: you must hold the admin role, and the sign-in must carry the scope for organization-wide management. That scope is named `org:admin`, and a sign-in made with it is an admin sign-in.